**Where does the beta flag string go in the Anthropic C# SDK?**

*Also, can I keep my `UserMessageParam` objects?*

The flag goes in the `Betas` property of the beta `MessageCreateParams`. Your message objects need to change: on the beta endpoint, a user turn is a `BetaUserMessageParam`, not a `UserMessageParam`. A minimal beta Claude API request looks like this:

```csharp
using System;
using Anthropic;
using Anthropic.Models.Beta.Messages;

AnthropicClient client = new();

var response = await client.Beta.Messages.Create(new MessageCreateParams
{
    Model = "claude-opus-5-6",
    MaxTokens = 4096,
    Betas = ["<beta-flag>"],
    Messages = [ new BetaUserMessageParam { Content = "..." } ],
});

Console.WriteLine(response);
```

Replace `<beta-flag>` with the flag your feature requires; context editing, for example, uses `context-management-2025-06-27`. The import is `Anthropic.Models.Beta.Messages`, and the method is `client.Beta.Messages.Create`.